**The skill description as a troubleshooting point in the Claude Agent SDK**

A skill's `description` is a frontmatter field in its `SKILL.md` file, and Claude invokes the skill when a request matches it. When Claude doesn't use a skill in a Claude Agent SDK session, review this field. It should be specific, and it should include relevant keywords. The Agent Skills best practices guide has advice on writing effective descriptions. The file below shows where the field sits.

```markdown
---
name: security-check
description: Run a security vulnerability scan
---
```